**Clicking the Anthropic managed card does nothing for me. Browser bug?** *Trying to get a workspace off our own bucket in the Claude Console.*

Check your organization's policy before blaming the browser. When the **Anthropic managed** card on a workspace's **Data retention** page can't be selected, change your organization's policy for new workspaces first, then return to the page.

Know what the card does before you save. It takes the workspace off your customer-owned bucket for Sealed Safety Data and also off Enterprise Frontier Safeguards (EFS, in beta). It can turn Anthropic Human Review back on as well. Respond to the workspace's open Safety Cases and wait until they close before making the change.